An event viewer for a software company's admins has Older and Newer buttons. Its code assumes the end has arrived whenever a batch is smaller than requested, and it sometimes disables Older too early.

The viewer reads the Activity Feed of the Compliance API, where a page can hold fewer than `limit` activities while `has_more` is still `true`. The signal to stop is `has_more` being `false`.

Each response returns two cursors, which are position markers. Older sends `last_id` as `after_id`, since the feed runs newest first. Newer sends `first_id` as `before_id` to return to the previous page. A request may set only one of the two.

```bash
curl --fail-with-body -sS -G \
  "https://api.anthropic.com/v1/compliance/activities" \
  -H "x-api-key: $ANTHROPIC_COMPLIANCE_ACCESS_KEY" \
  -H "anthropic-version: 2026-10-21" \
  --data-urlencode "limit=2" \
  --data-urlencode "after_id=$LAST_ID"
```

`LAST_ID` holds the `last_id` from the preceding response.